An IT developer at a publishing house is sketching a screen where managers look up an editor's Claude spending cap, see how much is used so far, then raise the cap or undo an exception. She needs to map each button to a call.

For Claude Enterprise organizations, the Spend Limits API has eight endpoints across two resources. Her screen uses the spend limits resource, which has four:

- `GET /v1/organizations/spend_limits/effective` reads each member's effective limit, meaning the one that applies, and period-to-date spend.
- `GET /v1/organizations/spend_limits/{spend_limit_id}` reads one configured limit by ID.
- `POST /v1/organizations/spend_limits` sets a per-user override, a limit pinned to one member.
- `DELETE /v1/organizations/spend_limits/{spend_limit_id}` clears that override.

The other four endpoints belong to the second resource, spend limit increase requests. Every call needs an Enterprise Admin API key with the matching read or write scope.